A law firm is building a contract review tool on the Claude API. Its infrastructure team already runs Azure Key Vault and would like the encryption key for its Claude data to be one that it creates and keeps in its own vault.

Customer-managed encryption keys (CMEK) with Azure Key Vault fit this goal. The setup has three parts. The team creates a key in its own vault, gives Anthropic access to that key, and then puts the key to use in Claude. The first two parts happen in Azure. The last part happens in Claude, and it works for both Claude Platform and Claude Enterprise.

Claude Code can walk through the setup with this prompt:

```text
/claude-api help me configure a customer-managed encryption key with Azure Key Vault
```